**Claude in Microsoft Foundry in three stages**

**Before general availability: the Foundry Preview.** The option for running Claude in Microsoft Foundry that is now called "hosted on Anthropic" previously went by the name Foundry Preview.

**At general availability: a launch on Azure.** Anthropic described two ways to run Claude in Foundry, "hosted on Azure" and "hosted on Anthropic". The models available to start through a customer's Azure account were Claude Opus 4.8 and Claude Haiku 4.5, offered in the Messages API. They came with core capabilities such as prompt caching and extended thinking, for use cases ranging from coding and agentic work to complex reasoning.

The launch also identified the hardware, through a statement from NVIDIA: "With Claude now available in Microsoft Foundry running on NVIDIA GB300 GPUs, more organizations can run advanced, specialized AI agents with the performance, scale and security needed for production." NVIDIA added that it uses autonomous AI agents every day to help its teams "move faster and think bigger."

**Afterward: two stated intentions.** Anthropic made two forward-looking statements and attached a date to neither. The first was that it would continue expanding what is available in Foundry over time. The second concerned the gap between the two hosting options: Anthropic said it aims, over time, to have feature and model parity between the hosted on Azure offering and the Anthropic-hosted one.